When a `claude -p` run doesn't register the plugin marketplace that a repository declares under `extraKnownMarketplaces` in `.claude/settings.json`, folder trust is the thing to check. Claude Code applies those entries in a non-interactive run only if trust for the folder already exists. There are two ways to establish it. Someone can open the folder in an interactive session and accept the workspace trust dialog, the same step that lets interactive sessions register the marketplace. Alternatively, set the folder's flag in `~/.claude.json`, which is named `hasTrustDialogAccepted`.